A team that wants numbers delivered in Slack may need a one-off chart from its warehouse, a metrics report that arrives on a schedule, or a chart made only from what was posted in a channel. All three kinds of request go to Claude Tag, which people reach by mentioning `@Claude` in a Slack message. The answer lands in the same thread as the question. Of the three, charting from channel history is the one that works without connecting anything.